**We pay for CKEditor's premium edition. I assumed the Claude plugin sticks to the free GPL version, so it's no use for track changes, correct?**

No, the CKEditor plugin for Claude supports premium features too. Its marketplace listing says premium support includes collaborative editing, track changes and AI writing assistance, so track changes is named directly. The plugin also helps set license keys for both the free (GPL) and premium editions of CKEditor 5. One of the prompts its listing suggests is aimed at this case: "Set up CKEditor with premium features in my Next.js project".